The `launch-review` skill in the product-legal plugin of Anthropic's claude-for-legal repository has Claude read a product requirements document, check each category of a legal team's framework and write a review memo. Among the things it lists as outside its role is approval itself: "It doesn't approve the launch. It informs the approval." The memo is therefore input to the launch decision and not the sign-off.